The `tool_use_id` field scopes a Claude Managed Agents `user.tool_confirmation` to the one tool-use event whose `event.id` it contains. When multiple calls are pending, the client therefore responds once for every event that carries `evaluated_permission === 'ask'`. The TypeScript below assumes that `pending` is the application's own array of such events and that `approve()` is the developer's decision function:

```ts
for (const event of pending) {
  await client.beta.sessions.events.send(session.id, {
    events: [{
      type: 'user.tool_confirmation',
      tool_use_id: event.id,
      result: (await approve(event)) ? 'allow' : 'deny',
    }],
  })
}
```